**A lookup table is not a verdict**

An engineering lead, Sofia, wants to settle her team's debate about a support agent on the Claude API. She found the Claude Cookbook's table that maps workload traits to context-management primitives and plans to make it team policy.

The table suggests what to try first. It pairs the memory tool (notes persisted across sessions) with work spanning days or weeks, tool-result clearing (dropping old tool output) with large re-fetchable results, and compaction (summarizing history) with dialogue-heavy context. These pairings are hypotheses to test on one's own agent, not answers, because every workload has quirks that a table can't capture.

Sofia should pick the suggested primitive as a starting point, run the support agent under a handful of configurations, and compare task quality, latency and token spend before committing.